**Q: My parser expects a bare JSON array back when I list a Managed Agents session's events. That's what the endpoint returns, right?**

The response is an object, and the array sits inside it. A successful (200) reply from List Events (`GET /v1/sessions/{session_id}/events`) in the Claude Managed Agents beta has two top-level fields. `data` is the array of session event objects, and `next_page` is a pagination cursor, a string that points to the following page of results.

```json
{
  "data": [
    {
      "id": "sevt_011CZkZGPp1iBcp4kaQSihUm",
      "content": [{"text": "Where is my order #1234?", "type": "text"}],
      "type": "user.message",
      "processed_at": "2026-03-15T10:00:00Z"
    }
  ],
  "next_page": "page_MjAyNS0wNS0xNFQwMDowMDowMFo="
}
```

Have the parser iterate over `data`, and check `next_page` to learn whether more events remain. It is null when there are none.